**MCP integrations with skills**

Skills added to an MCP integration bring its users four benefits, according to Anthropic's "Complete Guide to Building Skills for Claude". MCP connects Claude to a service, and skills teach Claude to use that service effectively. With skills in place, the guide lists:

- pre-built workflows that activate automatically when needed
- consistent, reliable tool usage
- best practices embedded in every interaction
- a lower learning curve for the integration